An application that calls the Claude API needs a way to tell a declined request from an answered one, and it needs to know whether trying again is worthwhile. The response carries the answer in its stop reason field: a declined request comes back with `stop_reason: "refusal"`. Sending that request to a different model usually produces an answer. The Claude Platform feature that covers this signal and the handoff to another model is called refusals and fallback.